Receiving unprocessed Zoom audio and video on Linux takes two subscriptions. Audio is requested with `GetAudioRawdataHelper()->subscribe(new AudioRawDataDelegate())`, and the video of a given user with `GetRawdataRendererHelper()->subscribe(userId, RAW_DATA_TYPE_VIDEO, new VideoRawDataDelegate())`, where both delegates are application-defined callback classes. Before subscribing, the Zoom plugin's Raw Recording guide turns raw recording on through the meeting service's recording controller:

```cpp
auto recCtl = m_meetingService->GetMeetingRecordingController();
recCtl->StartRawRecording();
```

The enabling step is therefore `GetMeetingRecordingController()` followed by `StartRawRecording()`.